# Per-subagent reasoning effort and permissions (Python Agent SDK)

Reasoning effort can be set for an individual subagent in the Python Agent SDK, using an integer or one of the named `EffortLevel` strings; the optional `effort` field of `AgentDefinition` holds it. How tool execution is permitted inside that same agent is requested with a mode such as `"acceptEdits"` in the optional `permissionMode` field. Whether the requested mode takes effect is determined by the subagent inheritance rules.

```python
from claude_agent_sdk import AgentDefinition

fixer = AgentDefinition(
    description="Applies small code fixes",
    prompt="Fix the reported issues.",
    permissionMode="acceptEdits",
    effort="low",
)
```